A data scientist at an agricultural supplier wants to confirm that her team's cloud environment is set to install the Python libraries and system tools her scripts depend on. The `anthropic_beta_environments` data source of the Anthropic Terraform provider shows the package manager configuration under `items.config.cloud.packages`.

Packages to install are grouped by package manager, and each group is a List of String: `apt` for Ubuntu/Debian, `cargo` for Rust, `gem` for Ruby, `go` for Go, `npm` for Node.js and `pip` for Python. The block also has a `type` string, the package configuration type, whose only available value is "packages". Assuming the first environment is a cloud one, she checks `pip` and `apt`:

```hcl
output "installs" {
  value = {
    pip = data.anthropic_beta_environments.all.items[0].config.cloud.packages.pip
    apt = data.anthropic_beta_environments.all.items[0].config.cloud.packages.apt
  }
}
```